# Decision guide: inference provider, usage limits and caching in Claude Desktop (3P)

These choices apply to third-party (3P) deployments of Claude Desktop, where the `inferenceProvider` setting names the provider that serves the model.

**Which new provider fits?** Version 19.9903.0 (2026-12-10) added two:

| Provider | `inferenceProvider` | Companion keys |
|---|---|---|
| Claude Platform on AWS | `anthropicAws` | `inferenceAnthropicAwsRegion`, `inferenceAnthropicAwsWorkspaceId` |
| Claude Models on Google Cloud (Anthropic managed) | `anthropicGoogleCloud` | `inferenceAnthropicGoogleCloudProjectId`, `inferenceAnthropicGoogleCloudWorkspaceId` |

Each takes a workspace ID. AWS pairs it with a region, and Google Cloud pairs it with a project ID.

**Does the token limit need revisiting?** It deserves a look if people run long tasks. From v19.9903.0, `inferenceMaxTokensPerWindow` counted all output of each model call while Claude was working, including calls made by subagents, so long tasks reached the limit sooner than before.

**Should the provider receive usage tags?** The beta setting `usageTags` changed in v19.28495.1 (2026-12-15). With `header`, a tag also went to the model provider as a request header. With `chatsAndSessions`, people could tag chats and Code sessions outside projects. Tagging began working in SSH and WSL sessions as well.

**Do scheduled tasks pause for long stretches?** On installs without the Admin Console, v19.28495.1 made scheduled tasks ask the model provider to cache the conversation for five minutes rather than an hour. The shorter cache costs less to write, but a run that pauses longer than five minutes can cost more.